A developer new to the project wants to read how each agent is defined and which files create the resources the app relies on. In Anthropic's Deal Desk workshop, built on the Claude Managed Agents API, two folders answer this. `seed/` contains the shared workshop assets: agent and sub-agent definitions in `seed/agents/*.yaml`, the sandbox config in `seed/environments/research.yaml`, memory entries, CSVs of fictional acquisition targets, and the outcome rubric. `bin/` contains the provisioning scripts. They are idempotent, they hit the Managed Agents API once, and they write the resulting IDs into `.env`. Both the `starter/` and `solution/` apps read the same `.env` values, so they share the provisioned resources.